**Triggering Claude when work changes state**

Claude can start work at one media agency because something changed on a Notion board: actions watch the boards and fire off to Claude. For more complex server-side agents, which would run alongside those hosted in Notion, the same team was evaluating the Claude Agent SDK when Anthropic wrote its case study. The board-triggered setup uses Managed Agents inside Notion, and Brainlabs was among the early customers running it.